**Decision Guide: What to Delegate to a Coding Agent**

This guide applies the claims in Anthropic's article on the key benefits of agentic coding, the practice of letting AI agents such as Claude Code execute entire development tasks.

**Is it a feature that fits a short description?** State the requirement. For "add pagination to the user listing API," Anthropic says an agent finds the relevant endpoint, studies the current implementation and adds pagination logic in line with the project's patterns. It then updates related tests and confirms that the change integrates with existing database queries.

**Does the change span many files?** Anthropic says Claude Code excels at multi-file operations. It reads the entire project structure, understands build configurations, recognizes framework conventions and keeps changes consistent. When a data model refactor affects dozens of components, the article says Claude Code updates every reference, aligns type definitions and makes database migrations handle edge cases.

**Does it normally need a senior engineer?** Complex refactoring, performance optimization and security audits typically require senior expertise. Anthropic says they can be delegated to agents, with the developer reviewing the work and guiding the approach.

**Is a deadline putting quality at risk?** The article observes that under pressure developers might take shortcuts, miss edge cases or skip documentation. Agentic systems, it says, check every change against established patterns and best practices. The issues they can identify include security vulnerabilities in input handling, N+1 query patterns that degrade database performance, race conditions in concurrent code and memory leaks in long-running processes.